A senior security engineer writes alert rules all day and knows exactly how each alert should be handled, but that knowledge stays in his head and rarely reaches the night shift. Vega's detection skills were designed for expertise like his. Vega built on Anthropic's Agent Skills format to introduce them as an open standard that lets cyber defense engineers codify what they know as an agentic loop: how to triage, investigate and optimize a detection. The engineer writes this guidance when the detection is authored, and it is then applied to every alert.

Vega released the standard at detectionskills.io. According to its Claude customer case study, this enables security teams across platforms to encode their judgment and share it with the community.